**IAM policy for Claude Code on Amazon Bedrock: Bedrock actions**

The IAM policy that Claude Code needs on Amazon Bedrock opens with a statement that allows four `bedrock:` actions on inference profiles, application inference profiles, and foundation models. For tighter permissions, narrow `Resource` to specific inference profile ARNs. These actions don't cover the Mantle endpoint, an Amazon Bedrock endpoint whose IAM actions use the `bedrock-mantle:` prefix.

```json
{
  "Sid": "AllowModelAndInferenceProfileAccess",
  "Effect": "Allow",
  "Action": [
    "bedrock:InvokeModel",
    "bedrock:InvokeModelWithResponseStream",
    "bedrock:ListInferenceProfiles",
    "bedrock:GetInferenceProfile"
  ],
  "Resource": [
    "arn:aws:bedrock:*:*:inference-profile/*",
    "arn:aws:bedrock:*:*:application-inference-profile/*",
    "arn:aws:bedrock:*:*:foundation-model/*"
  ]
}
```